**Which organizations are ruled out of Enterprise Frontier Safeguards because of health data?**

On Claude Platform, any organization that processes protected health information (PHI) is ruled out. Accepting the terms for Enterprise Frontier Safeguards (EFS), the beta Zero Data Retention offering for Claude's most capable models, gives access only to organizations that don't process PHI. Holding a Business Associate Agreement (BAA) with Anthropic makes no difference to that rule.

On two other platforms, the BAA itself is the limiting factor. For an organization that has a BAA with Anthropic, EFS is not currently available on Claude Models on Google Cloud (Google managed) or on Amazon Bedrock.